A developer adapting classroom tools for a school network wonders whether a quiz shown on a projector might end up worded differently from the same quiz delivered as a web page. He is reading Anthropic's k12-check-for-understanding skill, which builds short formative math checks and can deliver them either as Claude slides or as `.html` files.

Both forms take their content from one place. When the check is rendered as Claude slides, `references/output.md` still sets the items with their exact wording and order, what a figure's description may say, the sections of the teacher guide, and the rule of no provenance. The other parts of `references/output.md` do not carry over: its file names, styles and HTML templates are only for the file path, meaning the route that writes files. The developer should expect the content rules on both routes and the templates on only one.